The example CLAUDE.md in Anthropic's repository anthropics/cwc-long-running-agents gives Claude two startup checks to perform after it reads `PROGRESS.md`, the handoff note from the previous session. The first shows what was just committed:

```bash
git log --oneline -10
```

The second is a single run of the project's smoke test, or of `npm run build` / `npm test`. In the file's words, the point is to know "you're starting from a working tree, not a broken handoff."